Consider a Claude Messages API request that spent 180,000 input and 3,500 output tokens summarizing the conversation, then 23,000 input and 1,000 output tokens answering. A logger that records `usage.input_tokens` and `usage.output_tokens` would note just 23,000 and 1,000, since those fields exclude the summarizing step of threshold compaction (beta `compact-2026-01-12`). The consumed and billed totals, 203,000 input and 4,500 output tokens, come from adding together all entries of `usage.iterations`.